When Wolfram Alpha answers with a status other than 200, the Claude Cookbook's Python tool-use recipe from April 3, 2024 keeps the conversation going instead of raising an exception. Claude receives text of the form "Error:", then the status code, then the response body, delivered in the same tool result slot that a successful computation would fill. On a 200 reply, the body text is sent unchanged. This branching is written inside `wolfram_alpha_query`.

```python
response = requests.get(url, timeout=30)
if response.status_code == 200:
    return response.text
else:
    return f"Error: {response.status_code}: {response.text}"
```